`next_page` is the pagination cursor in the response of List Files (`GET /v1/files`), part of the Claude API's beta Files API. The value is opaque, and page cursors carry the prefix `page_`. Sending it back as the `?page=` query parameter fetches the following page. A null `next_page` means that there are no more results. Below, `$NEXT_PAGE` holds the cursor from the previous response:

```bash
curl "https://api.anthropic.com/v1/files?page=$NEXT_PAGE" \
    -H 'anthropic-version: 2026-10-21' \
    -H "Authorization: Bearer $ANTHROPIC_API_KEY"
```